After one afternoon of setup, a nonprofit's grants writer expected her new AI review workflow to run untouched. The early results miss details she cares about, and she wonders whether she did something wrong. Nicole Judson, Influencer Marketing Manager at Miro, warned teams new to Claude Cowork about that expectation in Anthropic's Q&A. "The pitfall to avoid is thinking you can set it and forget it," she said. Her reason was that "The output is only as good as the context you give it, and that takes some iteration to get right." Context means the background material a person supplies. In Judson's influencer review workflow, it was an event brief with naming conventions, product references and off-limits topics. On her account, the grants writer should expect to revise what she gives Cowork and try again.